Regression snapshots for a chess-coaching bot record `stop_sequence` as "not returned" whenever the attribute reads `None`. That label can be wrong. In the Anthropic Python SDK, a documented field on a Claude API response is `None` in two separate cases: the API sent it as `null`, or the API left it out altogether. The attribute alone cannot say which happened.

The response's `model_fields_set` settles it. Once the value is known to be `None`, test whether the field's name appears there:

```python
from anthropic import Anthropic

client = Anthropic()

response = client.messages.create(
    model="claude-opus-5-6",
    max_tokens=1024,
    messages=[{"role": "user", "content": "Explain a knight fork."}],
)
if response.stop_sequence is None:
    if "stop_sequence" not in response.model_fields_set:
        label = "missing"
    else:
        label = "null"
    print(label)
```

The `not in` test is true when the response never contained the field. It is false when the field arrived with a `null` value.